`.claude/hooks/commit-on-stop.sh` is an example Claude Code hook included in the `claude-code-config` directory of Anthropic's GitHub repository anthropics/cwc-long-running-agents. It makes a commit at the end of every session. The hook is one of several long-running agent primitives in that config, which lists `git` among its requirements alongside `bash` and `python3`.